# Questions and Answers: Notice When a Government Asks Anthropic for Data

**Will Anthropic tell me if a government requests my data?**
Yes, as a rule. Anthropic provides notice to users whose data is the subject of a government request.

**When might I not receive notice?**
Two kinds of circumstance can set the notice commitment aside. The first is that Anthropic believes the law prohibits it from notifying you. The second is a group of exceptions that Anthropic characterizes as rare, among them a child being at risk of harm and cases of emergency. Those two are named as examples within the group, not as a complete list.

**My company uses Anthropic's API. Who does a government requester deal with first?**
Generally your company. When data is sought on an API customer, Anthropic will generally ask the requester to contact that customer in the first instance. The same practice holds for enterprise customers.

**Does the policy on government requests apply only to organizations that are Anthropic's customers?**
No. It covers information about customers and also information about end users of Anthropic's services. For both, Anthropic requires valid legal process before disclosure, with an exception when it believes that an emergency may result in imminent physical harm or death and that providing the information without delay may avert it.

**What is the reasoning behind these commitments?**
Anthropic regards trust and transparency as paramount values, and its handling of governmental requests for user information is built on them.